**Missing counts on an NCR: does `root-cause-capa` estimate them?**

Never. The NCR (nonconformance report) contract in the claude-for-manufacturing plugin of the GitHub repository anthropics/claude-plugins-official has the `root-cause-capa` skill leave missing quantities unsupplied, in two situations.

A null `qty_found` means that the number of parts found was not recorded. The skill then uses `qty_found_reason`, the field describing what the original record holds instead, and never fills in a count.

A containment entry, which records suspect parts at one physical location, may have `checked: false`, meaning nobody has verified that location. The skill carries such an entry forward as unverified and never treats it as zero.